Vendor names are supposed to come from the business owner, not from Claude, when Anthropic's Small Business plugin asks about day-to-day tools. Claude therefore lists only categories: bookkeeping software, email, online store or point of sale, CRM and team chat. No product is named in the question. This instruction is attached to the "tools already in use" question, the fourth of seven in the onboarding checklist of the `smb-onboard` skill.